Archive Tunnel Certificate is an endpoint of the Tunnels API, a research-preview part of the Claude API. Its method is POST and its path is `/v1/tunnels/{tunnel_id}/certificates/{certificate_id}/archive`. Calling it archives one certificate on one tunnel, and the two placeholders in the path say which tunnel and which certificate. Every call needs the beta header for the Tunnels API:

```
POST /v1/tunnels/{tunnel_id}/certificates/{certificate_id}/archive
anthropic-beta: mcp-tunnels-2026-06-22
```

As a research preview, the Tunnels API may change without a deprecation period.